**Q: I installed the partner-built Zoom plugin for Claude. I assume I should start by calling `zoom-rtms` myself if I want to process live meeting audio?**

No. The `zoom-rtms` skill, which covers Zoom Realtime Media Streams (RTMS), is marked as not user-invocable in its frontmatter. An excerpt:

```yaml
name: zoom-rtms
user-invocable: false
triggers:
  - "real-time media"
  - "rtms"
  - "raw audio"
  - "websocket media"
  - "live transcript"
  - "contact center voice media"
```

Those trigger phrases are a few of the topics the skill lists. Its own guidance is to prefer the `build-zoom-bot` skill first, which the plugin offers as the `/build-zoom-bot` slash workflow for bots, recorders, and real-time meeting processors. After that, `zoom-rtms` serves as the reference for stream types, capabilities, and implementation constraints specific to RTMS.